A release helper agent whose agent toolset calls should all stop for approval needs the `always_ask` permission policy applied across that toolset. In Claude Managed Agents (beta), the toolset's type is `agent_toolset_20260401`, and the policy goes in its `default_config`. Build the list in Python, then hand it to `client.beta.agents.create()` together with `name` and `model`:

```python
tools = [{"type": "agent_toolset_20260401", "default_config": {"permission_policy": {"type": "always_ask"}}}]

agent = client.beta.agents.create(
    name="Release Helper",
    model="claude-opus-5-6",
    tools=tools,
)
```